SDK accumulator helpers take care of content block `index` bookkeeping (`Index` in C# and Go) for Claude Managed Agents event deltas (beta), and each SDK that supports the feature includes one. In Python the helper is `accumulate_managed_agents_event`, called here with `previews`, a dictionary keyed by event ID, and an `event_delta` event:

```python
preview = accumulate_managed_agents_event(
    previews.get(event.event_id), event
)
```

For custom bookkeeping there is a manual pattern that works in every language: hold preview text in a temporary map keyed by `(event_id, index)`, using the generated event types.